Keeping all delegated work with agents whose prompts and tools you wrote takes two matching settings in Claude Managed Agents (beta), one for direct delegation and one for background workflow runs. Each side must name at least one agent; an empty list on a restricted side gets the request rejected with status 400. The switch is `inline_agents`, disabled under `subagents`, under `workflows`, or under both in the `multiagent_20261001` block (not available on Amazon Bedrock). In Python:

```python
multiagent={
    "type": "multiagent_20261001",
    "subagents": {"type": "enabled", "predefined_agents": [...],
                  "inline_agents": {"type": "disabled"}},
    "workflows": {"type": "enabled", "predefined_agents": [...],
                  "inline_agents": {"type": "disabled"}},
}
```